**Q: What's the hands-on part of Lesson 5 in AI Fluency for Students? Do I need an AI chat open to start?**

You don't need one for the Foundation Building step, because it is done offline. The exercise in Lesson 5 of Claude Academy's AI Fluency for Students, "Being the human in the loop," helps you develop a thoughtful, practical policy for your AI use that you will actually follow.

Foundation Building has an estimated time of 10 minutes. During it, you go offline, consider everything you have learned in the course, and jot down your initial thoughts. The prompts ask you to explore your own values and boundaries and to consider the perspectives of other people.